**`unknown_error` isn't much of a hint. Is there a known cause for it on deployment runs?**

One known cause is a retired model. For a scheduled deployment in Claude Managed Agents (beta), check three places: the agent version that the deployment runs, that agent's advisor, and any agent it lists. If one of them uses a retired model, the next scheduled trigger fails, records a run with `error.type: "unknown_error"`, and pauses the deployment.

Claude Platform on AWS shows different symptoms for a retired model. There the deployment stays active, and every scheduled trigger records a `session_creation_rejected_error` run. That continues until you make the agent changes for the retired model and move the deployment to the agent's latest version, by updating the deployment with the same agent ID in `agent`.